Three threads in a row have tripped over the same quirk: a vendor's sandbox returns dates in a different format from production. Dana, a backend developer, wants that written down where future work will see it.

Project memory in Claude Code Projects (public beta) is built for this. It holds notes Claude keeps about the project, such as requirements, decisions, and pitfalls, stored as files. In the project conversation or any cloud thread, she asks Claude to remember the date quirk, and she can ask it to forget the note later.

In **Project settings > Memory** she can read the files and delete any except `MEMORY.md`. Project memory is separate from the auto memory of her local sessions. It requires memory to be on in claude.ai, and a thread running on her computer through Remote Control starts without the memory files loaded.